When an agent fails to keep polling a long-running Model Context Protocol (MCP) tool, such as a deep research job, one fix is to give the model a tool to call instead of ending its turn. The trade-off is lost concurrency, because the model cannot work on anything else in the meantime. SEP-1686 (Tasks), dated 2025-10-20 and kept as a historical record of the experimental tasks feature in the `2025-11-25` specification, described this workaround as adding a `wait` tool.